# Code review: upload check and error handling in a Python connector for Claude

This review covers an MCP server on `mcp` 2.3.0 that receives files from Claude through the experimental `io.modelcontextprotocol/files` extension. `declared` holds the extension settings that the call declares. The submitted code:

```python
if not declared.get("upload"):
    raise ValueError("uploads unsupported")
try:
    return await first_call(params, ctx)
except Exception as error:
    print(error)
    raise
```

**The truth test is wrong.** A call that supports uploads sends `"upload": {}`, which Python treats as false, so this line refuses valid calls. Check the type instead.

**The refusal has the wrong form.** It should be an `MCPError` with code `-32021`, raised only when uploads aren't declared, the file's `size` is above 0 and the file has no `data`:

```python
from mcp.shared.exceptions import MCPError

FILES = "io.modelcontextprotocol/files"

can_upload = isinstance(declared.get("upload"), dict)
if not can_upload and file["size"] > 0 and "data" not in file:
    raise MCPError(
        -32021,
        "This app can't send files to this connector, so the tool didn't run.",
        {"requiredCapabilities": {"extensions": {FILES: {"upload": {}}}}},
    )
```

**The handler leaks exception text.** That text can contain a URL, so log only the error's type. Let deliberate protocol errors from `first_call` and `second_call`, such as `-32602`, pass through, and convert everything else:

```python
except MCPError:
    raise
except Exception:
    return {
        "resultType": "complete",
        "isError": True,
        "content": [{"type": "text", "text": "The tool failed. It might have done part of its work."}],
    }
```

**Check `list_tools` too.** The block above doesn't cover it. Catch exceptions there yourself and raise error `-32603` with a message that you write, using `from None`. If you don't, an exception's text and any URL in it can reach Claude or your logs.